# Troubleshooting a first Claude plugin

These entries cover problems that come up while testing a plugin (a folder of skills, MCP connectors, commands, and agents) in Claude Code and preparing it for Anthropic's directory.

**Claude says that it can't reach the MCP server.** Run `/mcp` in the session to view the server's connection state. If `.mcp.json` still holds the quickstart's placeholder, failure is the expected result:

```json
{
  "mcpServers": {
    "expenses": {
      "type": "http",
      "url": "https://mcp.example.com/mcp"
    }
  }
}
```

Nothing runs at `mcp.example.com`, so `expenses` is marked as failed and the skill's tool calls can't get through. Put in your own server's URL, or leave the file out.

**The skill doesn't load during a test.** Compare what you typed with the `description` line in the skill's `SKILL.md`, since that line is what Claude uses to decide when to load the skill. Describe a situation that it names. For an expense skill, mention a receipt that you want reimbursed.

**`claude plugin validate` passed, but the portal reports a README, license, or name problem.** The two results don't conflict. The command looks only for syntax and schema errors. The directory's own checks run when you select **Validate** in the developer portal at claude.ai/directory/manage, and that button runs all validation checks.

**The directory refuses the plugin's name.** A name that another organization has already listed is refused. The quickstart's `expense-reports` plugin is a demonstration of the format and shouldn't be submitted, because the directory is meant for plugins that other people will use. Build a plugin with its own name, skills, and connector.